Shutting down everything a retired service account started in Managed Agents takes direct action on Claude Models on Google Cloud (Anthropic managed), because removing its access halts nothing already under way. Scheduled runs continue without a fresh look at the creator's permissions, so each deployment has to be paused or archived. Each running session has to be brought to `idle` before archiving or deletion. The way to halt one is to send it a lone event, with nothing else alongside, of type `user.interrupt`.